Every time a new model comes out, a platform engineer's team dreads weeks of rework, and he wonders whether upgrades have to cost that much. Athena Intelligence avoided this by building on Claude's API without any model-specific integration code, according to Anthropic's case study on the company. A new model version is a config update in three steps: validate against the test suite, update the model pointer, deploy. When Claude Sonnet 4.6 launched, it was live on Athena within 30 minutes, with no retraining, re-prompting or downtime. CEO Brendon Geils explained why: "That's only possible because Claude's out-of-the-box instruction-following is strong enough that we've never needed brittle fine-tuned layers on top of it."